A research coordinator gives an agent two deliverables, a literature summary and a table of findings. Her developer has been guessing from logs which deliverable is on which round of rework.

Claude Managed Agents (beta API) tracks this in the session object's `outcome_evaluations` array. An outcome is something the agent should work toward, and Create Session (`POST /v1/sessions`) accepts `user.define_outcome` events in `initial_events`. The array holds one entry per `define_outcome` event sent to the session, so two outcomes yield two entries. An excerpt of one:

```json
{
  "type": "outcome_evaluation",
  "outcome_id": "outc_...",
  "description": "A table of findings",
  "iteration": 1
}
```

The server generates `outcome_id`, an `outc_` ID. The `description` says what the agent should produce. The `iteration` is the current revision cycle and is 0-indexed, so 1 means the second cycle.